A 500K-token input, or a 100K-token reply through the synchronous Messages API, fits within the limits of four current models. Claude Haiku 5.5, Claude Sonnet 5.6, Claude Opus 5.6 and Claude Fable 5.2 all have 1M context and 128K max output. Neither amount fits a model capped at 200K tokens of context and 64K tokens of output. Those smaller limits belong to Claude Haiku 4.5, which reads text and images and writes only text.